`Enumerate()` deserializes a streaming raw response in the Anthropic C# SDK to an `IAsyncEnumerable`, which `await foreach` can iterate. A raw response comes from a call prefixed with `WithRawResponse`, the prefix that gives access to headers, status code and raw body. Here the streaming method is `Messages.CreateStreaming`, `client` is an `AnthropicClient`, and `parameters` holds the request.

```csharp
using System;

var response = await client.WithRawResponse.Messages.CreateStreaming(parameters);
await foreach (var item in response.Enumerate())
{
    Console.WriteLine(item);
}
```